**Q: Requeued Claude Code session in the compliance feed. Which field tells me the runner it came off?**

Look at `excluded_runner_id`. In the `claude_code_runner_pool_session_queue_updated` activity returned by the Compliance API's `GET /v1/compliance/activities` endpoint, that optional field names the self-hosted runner the session was moved off when `action` is `"requeued"`, with a value such as "ccrunner_01HX...". The session whose queue state changed is in `session_id` (for example "cse_01HX..."). The pool is given in `runner_pool_id` (for example "ccpool_01HX..."), but only when it is known, so your parser should accept that field being missing or null. The same goes for `excluded_runner_id`, which is also optional and nullable.